**Five minutes and one hour**

Two time limits apply when the Claude Messages API keeps a conversation server-side through the `thread` field. Five minutes after the most recent request, the stored conversation expires; that clock starts over whenever the API stores another response. Deletion happens within 1 hour of the last use, at the latest. These figures describe message threads, a beta feature whose storage is best-effort and not guaranteed.